Organizations holding an existing Anthropic commitment can put it toward certain partner software on the Claude Marketplace, and one product where this applies is Harvey, the Claude-powered legal AI platform. The listing directs prospective buyers to contact the team to work out the purchasing path that suits their organization.